Should I keep clicking or ask someone? A developer setting up an internal training-quiz builder for a car rental company has hit a screen that doesn't match expectations.

During setup of Enterprise Frontier Safeguards (EFS, in beta) on Claude Platform on AWS, three situations in the Claude Console call for your Anthropic account team:

- The **Enterprise Frontier Safeguards** card is hidden.
- **Safety Case and Transcript storage**, the setting for Transcripts and Safety Cases that your team reads, isn't shown. Make contact before you save.
- Your bucket is refused. Make contact before you connect another bucket.

A fourth situation explains itself on screen. When the card is visible but marked **Ineligible**, read the badge's tooltip, which states the reason and what to do about it.